# Timing an instruction: from turn one, or from the middle

A system instruction tells Claude how to behave, and the Messages API accepts it in two places. The deciding question is when the instruction should start to apply.

An instruction that governs the whole conversation belongs in the top-level `system` field, spelled `system_` in the Ruby SDK and `System` in the C# and Go SDKs. An instruction that begins later goes into `messages` with `"role": "system"`. This mid-conversation system message works on supported models only.

Suppose a travel planner switches to a compact display on the second question. The new rule is inserted directly after that user turn, as in this Python list:

```python
messages = [
    {"role": "user", "content": "Suggest a weekend in Lisbon."},
    {"role": "assistant", "content": "Start in Alfama on Saturday morning."},
    {"role": "user", "content": "What should I pack?"},
    {"role": "system", "content": "Reply as a numbered list with no introduction."},
]
```

Later requests keep that message where it is and add new turns after it. It has as much authority as the top-level field, and the prompt cache for everything ahead of it stays valid.

System prompts also do work once done by a prefill, the final developer-written `assistant` message that only non-retired Claude 4.5 and earlier models accept. Describing a format in `system` shapes the output, and asking for a direct answer removes a preamble. Neither guarantees how the reply starts, so the planner inspects the text it receives.

For JSON that must match a schema, structured outputs are the tool instead, because the response follows the schema. An `enum` there confines a value to listed options, with capitalization as the exception on Claude 5.5 and earlier models.